**What stops turn two from bouncing back to the model that refused? I'm passing a `fallbacks` list to the Claude API.**

Sticky routing does. A `fallbacks` list is part of server-side fallback, where the API retries a refused request on another model for you, and sticky routing is how server-side fallback holds the conversation on whichever model answered. Suppose you request Claude Fable 5.1 and list `claude-opus-5`. If Fable 5.1 declines and Claude Opus 5 replies, sticky routing is the mechanism that keeps later turns on Claude Opus 5.

Each entry in the list must be a permitted fallback model of the model you requested. Claude Haiku 5.5 is the exception to all of this: it has no server-side fallback, and sending it a list returns a 400 error.